**Does the Pitch Agent's deck-checking skill have a set format for its findings, or does it report them however it likes?**

It has a set format. The ib-check-deck skill belongs to the Pitch Agent plugin in Anthropic's GitHub repository anthropics/financial-services, and it includes a reference file, `references/report-format.md`, headed "Deck Check Report Format". That file does two things. It gives a Markdown template for a Deck Check Report, the document that lists the issues found in a presentation. It also sets out a severity classification with three levels, named Critical, Important and Minor, and lists the kinds of issue that fall under each one.